**`ToolNameConflictErrorDetails` and `ToolReferenceUnresolvedErrorDetails`**

`ToolNameConflictErrorDetails` and `ToolReferenceUnresolvedErrorDetails` are two tool-related error-detail objects defined by the Claude Messages API. The first has an `error_code` field fixed to `"tool_name_conflict"`. The second has an `error_code` field fixed to `"tool_reference_unresolved"`. In Anthropic's API reference, `error_code` is the only field listed for either object.

```json
{"error_code": "tool_name_conflict"}
```